Creating and managing one's own launches from an assistant is a use that a Claude marketplace plugin supports, and six of its tool names relate to it. Alphabetically, they are `list_my_launches`, `open_launch_editor`, `prepare_launch_asset`, `start_launch`, `submit_launch` and `update_launch`. The plugin that provides them is Product Hunt, which lets people share something they built or found with the Product Hunt community.